The author of a pull request can count as one of the required approvers in Claude Approvals without approving, if a person with write access opened the pull request and a `seats` set (a rule's required people) includes the author. The author can meet `seats: 1` alone, except on a fork's or an outside contributor's pull request. Which person counts depends on the commit. At the commit that the pull request was opened with, it's the person who opened it. After a later push, it's the person who both wrote and pushed the latest commit.